**Top-level `SKILL.md` and the plugin manifest**

A top-level `SKILL.md` in an upload to the Claude Enterprise Plugins API can add to the plugin's manifest, which lives at `.claude-plugin/plugin.json`. This happens if the file's frontmatter declares plugin components under a manifest key, such as `commands` or `mcpServers`. The server merges those keys into the manifest, together with the frontmatter's `description`, `version`, and `license`. One key is excepted: `hooks` stay with the skill. Wherever both files set a value, `plugin.json` wins.